Public plugins in Claude appear with a label attached. On the Plugins page, which brought plugins, skills, and connectors together in place of three separate tabs, a public plugin is marked in one of two ways. Anthropic's Claude changelog gives the two labels as Verified and Community.